**Q: I'm writing a typed wrapper around the call that turns off a key. What shape comes back?**

A successful call to the Claude API's Disable API Key endpoint (`POST /v1/organizations/api_keys/{api_key_id}/disable`) returns an `APIKey` object describing the key. It has eleven fields: `type`, `id`, `created_at`, `created_by`, `expires_at`, `key_type`, `name`, `partial_key_hint`, `principal`, `scope` and `status`.

The `type` field is always `"api_key"`. Both `id` and `name` are strings. For your types, note that four fields can be `null`: `created_by`, `expires_at`, `partial_key_hint` and `principal`.